`VIDEO_SDK_TOKEN` is the token that an iOS app receives in order to join a Zoom Video SDK session. The Video SDK iOS reference in the Zoom plugin, a partner-built Claude plugin in Anthropic's knowledge-work-plugins repository, lists it under "Runtime-only values", apart from its table of environment variables. The reference states that the token "is generated backend-side and sent to app for join."